**A few of us have an idea for a new MCP group. I assumed we'd kick it off by opening a pull request with a charter and finding backing afterwards. Is that the order?**

The order is the reverse. A Model Context Protocol (MCP) working group or interest group must already be sponsored before its charter is submitted, and sponsorship comes through the "Forming a group" process. That process is where you start a group.

Once the group is sponsored, you move on to the charter: copy `.github/CHARTER_TEMPLATE.mdx` into your charter file in the `modelcontextprotocol/modelcontextprotocol` repository, replace the placeholders, run `npm run prep`, push, and open the pull request. A Core Maintainer then reviews it. The sponsorship requirement holds for both kinds of group.